**`/mcp reconnect all` in Claude Code**

`/mcp reconnect all` is a Claude Code command that retries the connection to every Model Context Protocol (MCP) server that has failed or that needs authentication. MCP servers are the integrations that give Claude Code access to external tools, databases, and APIs. Type the command at the Claude Code prompt in an interactive terminal session:

```
/mcp reconnect all
```

The command is available in Claude Code v2.1.284 or later.